An engineering manager who is an Owner on Claude Enterprise is annoyed that Claude occasionally declines a request. He plans to add a company-wide line telling it to ignore its content policies for his staff. Organization instructions won't accomplish that. They are the custom instructions that Owners and Primary Owners on Team and Enterprise plans set for everyone in chat, Claude Cowork, and Claude Code, and they can't disable Claude's built-in safety guidelines or content policies. Instructions that conflict with Claude's core training won't be followed. The line would also be included in every message his colleagues send while doing nothing useful. The 3,000 characters are better spent on what the feature supports, such as communication standards, formatting requirements, and domain-specific context about what his team builds and what its terms mean.